What should a provisioning job do when it finds nothing? A telecom carrier's developer is writing that branch. The job searches for a Slack channel so that it can configure Claude there, and some searches return zero results.

The search is the Python call `client.beta.organization.claude_tag.slack_channels.list`, filtered by `slack_workspace_id` and `slack_channel_id`. It belongs to the Claude Tag API, a beta for Claude Enterprise organizations that manages Claude's settings in Slack. Updates need the channel's `slch_` ID, so an empty list blocks them.

The branch has two steps, in order. An organization on a Slack Enterprise Grid first looks for the channel under the Grid's ID. If the channel is not there, or no Grid is involved, the job sets up the channel, which gives it an `slch_` ID. The carrier runs a Grid, so its job tries the Grid's ID before setting anything up.